An ed-tech company's admin dashboard lists Claude setting changes, but each row shows an ID starting with `cagt_` where staff expect a Slack channel. The developer searched the API responses for that ID and found nothing.

Claude Tag events in the Activity Feed identify a channel or workspace by an agent ID with the `cagt_` prefix. No response of the Claude Tag API (beta, Claude Enterprise only) holds that ID. The link to Slack is in the feed itself, in the `ccr_agent_slack_binding_created` event, which holds:

* `agent_id`: the agent ID
* `slack_team_id` and `slack_channel_id`: Slack's own IDs, with `slack_channel_id` empty for a workspace

The dashboard can build a lookup table from these events, keyed on `agent_id`. The match is possible only if the feed recorded a binding event for that channel or workspace, so the code needs a fallback for IDs it cannot resolve.